A morning digest that arrives at high priority only on days with urgent mail needs a priority computed at send time. In the email-agent demo of Anthropic's claude-agent-sdk-demos repository, a TypeScript listener (event-driven script) collects the unread total in an array named `parts`, adds a line for each non-empty category (urgent, regular, with attachments, newsletters) and sends everything as one message:

```typescript
await context.notify(parts.join(""), {
  priority: urgent.length > 0 ? "high" : "normal"
});
```

Here `urgent` is the list of unread emails filtered as urgent. The example that works this way is the `daily_summary` listener.